A price comparison tool sometimes gives thin answers, yet its monitoring shows only successful HTTP calls. Now and then the parser also crashes while looping over results.

Both symptoms fit how the web search tool on the Claude Messages API reports failures. When the tool hits a problem such as a rate limit, the API still answers with HTTP 200. The failure appears in the response body, where the `content` of the `web_search_tool_result` block is one error object in place of the usual list:

```json
{
  "type": "web_search_tool_result",
  "tool_use_id": "srvtoolu_a93jad",
  "content": {
    "type": "web_search_tool_result_error",
    "error_code": "max_uses_exceeded"
  }
}
```

The parser should check the shape of `content` before looping. If it is an object of type `web_search_tool_result_error`, the code records `error_code` in monitoring. If it is a list, the code processes the results.